Stored resources is the category covering files, skills, batches, and Claude Managed Agents resources in a move from an existing Anthropic organization to Claude Models on Google Cloud (Anthropic managed). The move is a cutover to a newly created organization, and all four kinds of resource remain in the organization you are leaving. Include them in the migration plan, alongside recreating access and updating your integration.